**Q: The Zoom Client View interface renders fine, but nobody can get into the meeting. I'm guessing duplicate event listeners are to blame?**

The Zoom plugin's checklist points elsewhere. In the fast decision tree of the Meeting SDK Web Client View 5-Minute Preflight Runbook, from Anthropic's knowledge-work-plugins repository, a UI that loads but cannot join indicates a wrong role, ZAK or password field, or invalid meeting data. The ZAK is the credential the runbook lists for host start flows when needed. Listeners attached more than once belong to a different branch of the tree, the one for random event behavior, so check the role, ZAK, password and meeting data first.